**Does the Claude API track my bash tool session for me? I figured there'd be some session ID, and that the API would expire the shell after a while.**

The API keeps no record of it. The Claude API is stateless, and nothing about your shell session travels from one request to the next. The bash tool is a client tool, so the bash process belongs to your application, and the lifecycle decisions do as well. Your code determines when the session starts, how long it stays alive, and when to restart it. The state that persists between commands, such as the working directory and environment variables, lives in the process you keep running.